**Flash cards: setting up custom roles for the Security posture page in claude.ai**

**Card 1.** *Where do you create a custom role, and where do you assign it to a group?*
Both happen on the Roles settings page under **Organization settings**, at https://claude.ai/admin-settings/roles.

**Card 2.** *Which tab and rows matter for the Security posture page?*
The **Admin permissions** tab. Its **Security posture** row, where present, holds the **Can view** and **Can manage** settings. **Owner access** is a row of its own on the same tab.

**Card 3.** *A group has a custom role with Can manage. One member's role type on the Members page is User. What does the custom role give that member on the page?*
Nothing. Custom roles open the page only when the role type is **Custom**. The answer is the same for **Admin**.

**Card 4.** *On which plan is the Security posture row not available?*
A HIPAA-ready Enterprise plan.

**Card 5.** *If custom roles have no Security posture row, who can reach the page?*
An **Owner**, a **Primary owner**, or a member whose custom role has **Owner access**.

**Card 6.** *Someone holds a qualifying role in the parent organization only. Can that person see your organization's page?*
No. The role has to be held in your organization, and this is true of every role that grants access.

**Card 7.** *What must be true of the organization before any role works?*
Security posture must be available to it.

**Card 8.** *What happens for a member whose roles supply none of this access?*
The member cannot see the page.